**VeriActa plugin for Claude: does it cover Czech and Estonian law too?**

Yes, according to the VeriActa listing in the Claude marketplace. The plugin's veriacta component answers questions about the law of European countries and of the EU, and the listing names Czechia and Estonia among the countries it currently covers. Alongside EU law, the countries named include Poland, Spain, Germany, Denmark, the Netherlands, Ireland, Finland, France, Sweden, Italy, Czechia, Estonia and Slovakia. The listing introduces these countries with the word "today", so they describe present coverage. The thirteen countries given here are among those covered and should not be read as the complete set.